The Slack administrator at a small architecture studio wants to try a data-analysis bot from a laptop. She has no internet-facing server and assumes Slack needs a web address to send messages to.

It doesn't for the Claude Cookbook's Slack data analyst bot (April 8, 2026), a Python bot built on Claude Managed Agents and Bolt for Python. The bot uses Slack's Socket Mode, in which Slack delivers events over a WebSocket, so no public URL is needed. The recipe's app manifest turns on Socket Mode along with the required scopes.

She sets up the Slack side like this:

1. Choose Create New App → From a manifest.
2. Paste in `slack_app_manifest.yaml`.
3. Install the app to the workspace.
4. Run `/invite @databot` in the channel where the bot should work.

She also copies two tokens for the bot, one starting `xoxb-` and one starting `xapp-`.